Client updates sometimes lag behind a server upgrade. Say self-hosted Claude Managed Agents is moving from 0.16.0 to 0.20.0, but the applications that follow sessions can't yet reconnect and list past events. Those applications would lose their event stream after 10 minutes of no events, see no error, and miss the rest of a turn that might still be running. Until the reconnect logic ships, the operator covers the gap by increasing `limits.event_stream_idle_timeout`.